**Q: A colleague told me skill descriptions should be slightly "pushy". It sounded odd, but is that really Anthropic's advice?**

Yes. The `skill-creator` skill in anthropics/claude-plugins-official says that Claude currently has a tendency to "undertrigger" skills, meaning not using them when they'd be useful; it names no model version for this claim. To combat that, it asks for descriptions that are a little bit "pushy".

Its illustration starts from "How to build a simple fast dashboard to display internal Anthropic data." and appends: "Make sure to use this skill whenever the user mentions dashboards, data visualization, internal metrics, or wants to display any kind of company data, even if they don't explicitly ask for a 'dashboard.'"